Hardening an organization against AI-enabled attacks is the goal of a Palo Alto Networks service that Anthropic described in May 2026. Led by experts and using Claude Opus, it uncovers hidden vulnerabilities, traces how they link into critical attack paths, and produces a hardening roadmap. Alongside this exposure analysis come hands-on transformation work and a benchmarked blueprint for machine-speed defense. The service is called Unit 42 Frontier AI Defense.